Choosing Accept or Edit on a playbook proposal does not by itself change the practice profile in Anthropic's Commercial Counsel plugin. The attorney is first meant to see the exact diff against `~/.claude/plugins/config/claude-for-legal/commercial-legal/CLAUDE.md` and give explicit confirmation, and Claude is told to write the change only then. This gate is an instruction in the `review-proposals` skill of the `commercial-legal` plugin, published in anthropics/claude-for-legal.